**Q: Can the Claude Security plugin's Early Reachability Audit flag a server that handles a message before the handshake step that's supposed to come first?**

That case is what the audit's protocol state boundary describes. A path is early against this boundary when the protocol permits a message type only after a transition but the implementation processes the message earlier. The transitions it names are version agreed, keys exchanged, channel opened and session bound. For example, if a protocol allows a message only once keys are exchanged and the code processes it beforehand, that path is early. The audit calls input processed before its gating transition a state-ordering gap and counts it as a finding, an enforcement gap in its own right.